Business Context Skills - Automations.app is a plugin listed in the Claude marketplace. According to its listing, it contains 12 business context skills. Those skills cover shared business knowledge, KPI (key performance indicator) definitions, account mapping, audience context, currencies, targets, reporting rules, privacy and AI-agent analysis. Named examples include business-context-intake and business-context-account-mapping.